A developer building a spreadsheet formula helper on Claude Sonnet 5 keeps adding prohibitions to the prompt: no background, no restating the question, no explaining basic functions. Users still complain that answers explain more than they wanted.

For a general reduction in verbosity on Claude Sonnet 5, a short instruction in the prompt is the starting point:

```text
Provide concise, focused responses. Skip non-essential context, and keep examples minimal.
```

Specific habits such as over-explaining can be addressed with additional instructions, and their form matters. With Claude Sonnet 5, positive examples that show communication at the right level of concision tend to be more effective than negative examples or rules about what not to do. The developer can replace the list of prohibitions with a sample exchange in which a user asks how to total a column and the reply gives the formula plus one sentence.